**What exactly is the "canonical URI" of an MCP server, and how detailed should it be?**

In the MCP authorization specification, version 2026-07-28, the canonical URI is the resource identifier specified in RFC 8707 Section 2 (Resource Indicators for OAuth 2.0). It aligns with the `resource` parameter in RFC 9728, OAuth 2.0 Protected Resource Metadata. This is the value an MCP client puts in the `resource` parameter of its authorization and token requests. As for detail, clients SHOULD give the most specific URI they can for the server they intend to access, following RFC 8707's guidance. For instance, `https://mcp.example.com/server/mcp` includes a path because the path is needed to identify an individual MCP server.